**Shell example: `claude plugin disable`, `enable`, and `uninstall --scope project`**

```bash
claude plugin disable formatter@your-org
claude plugin enable formatter@your-org
claude plugin uninstall formatter@your-org --scope project
```

Run in a shell, these Claude Code commands disable the plugin `formatter` from the `your-org` marketplace, enable it again, and then uninstall it at project scope. The first two omit `--scope`, so they act on the most specific scope whose settings already list the plugin. The last needs `--scope project` because `uninstall` otherwise acts on user scope.